**Access requirements of the Claude Tag API**

The Claude Tag API has beta status, its beta header is `experimental-claude-tag-2026-10-21`, and Claude Enterprise organizations are its only eligible users. In the Python SDK, the code below removes a channel permanently and needs the Enterprise Admin API key in the `ANTHROPIC_API_KEY` environment variable:

```python
client = anthropic.Anthropic()

deleted = client.beta.organization.claude_tag.slack_channels.delete(
    "slch_011CZkZmRt4vNq8sHbYw2KdX"
)

print(deleted.slack_channel_id)
```